Amazon Bedrock (not bedrock-runtime) and Microsoft Foundry (hosted on Azure) agree on three of their four models with preserved thinking in the Messages API: Claude Opus 5.5, Claude Sonnet 5.5, and Claude Haiku 5.5. Amazon Bedrock adds Claude Fable 5.1, while Microsoft Foundry (hosted on Azure) adds Claude Sonnet 5.6. Preserved thinking is the feature that determines which thinking blocks from earlier turns a model can use.